A developer at a franchise management company sends franchise agreements to Claude with the bare instruction "Summarize this." The operations team wanted fees and renewal terms, but the summaries dwell on other clauses. He wonders what he did wrong.

The cause is a lack of direction. No document has a single correct summary, and without clear guidance it can be difficult for Claude to determine which details belong in one. For the best results in legal summarization with Claude, identify the specific information that the summary should contain, and do it before building the workflow. In this case the developer sits down with the operations team, agrees on the points that matter to them, such as parties, fees and renewal terms, and writes those points down as the details for Claude to extract.